**Claude has no built-in reminder mechanism**

Claude, as presented in the reminder project of the Claude Academy course "Claude with Google Cloud's Vertex AI", does not know how to set a reminder by itself. Working out the correct date does not solve this: even with the right date calculated, Claude has no mechanism for actually creating the reminder. A custom tool written by the developer has to supply that capability before Claude can set up a future notification.